Firefox is not supported in the beta of Claude for Google Workspace, the Claude sidebar for Google Docs, Sheets, and Slides. Firefox, or another browser with strict tracking protection, can block the sidebar from talking to the document, so the sidebar opens but nothing happens when you send a message. Switch to Chrome, Edge, or Safari. If you are already using one of those three, reload the file and reopen Claude.